**Google Cloud's Agent Platform in SSH remote sessions**

Google Cloud's Agent Platform supports SSH remote sessions in Claude Desktop on third-party (3P) with in-app Workforce Identity sign-in or a credential helper. Three more kinds work on a Linux or macOS host with a sign-in on the host, in Claude Desktop 20.12914.0 or later: in-app Google sign-in, a credentials file and gcloud sign-in. Earlier versions refuse in-app Google sign-in. A Windows host refuses all three at session start. A credentials file is also refused when it isn't below the user's home directory on the device.